Developers on Lina Lopez's team push many small commits to each pull request, and she would like the security review to run again after every one of them. The claude-code-security-review GitHub Action offers the `run-every-commit` input for this. When it is `true`, Claude Code runs on each commit and the cache check is skipped. The input is optional and its default is `false`.

```yaml
- uses: anthropics/claude-code-security-review@main
  with:
    claude-api-key: ${{ secrets.CLAUDE_API_KEY }}
    run-every-commit: true
```

The README pairs the option with a warning: it may increase false positives, findings that are not real vulnerabilities, on pull requests that have many commits. That describes Lina's team exactly, so she has to weigh more frequent reviews against the chance of more noise.